**Missing `user_profile_id` goes into the leaf as null, same as any other missing field, right?**

No. Filling with `null` is the rule for required fields, and `user_profile_id` is optional in leaf version `0x02` of the Access Transparency transparency log (beta, Claude Compliance API). An optional field is never `null` in a leaf. What happens depends on the value the Activity Feed serves:

| Served value | Result |
| --- | --- |
| A string, including `""` | The key enters the leaf with that string |
| Omitted or `null` | The leaf has no such key |
| Any other JSON value | Reject the served event |

Test for the string type in your code. A truthiness check could discard the empty string, which does belong in the leaf.